Halfway through a rehearsal, a theatre's lighting assistant crashes. Claude asked the app to run its dimming function, but the brightness arrived as text where a number was expected. The developer's first idea is to constrain the shape of Claude's final reply.

That targets the wrong thing. Structured outputs on Claude Platform include two features, and the choice follows from what is failing:

- **JSON outputs** (`output_config.format`) set the format of Claude's response. They would fit if the app could not parse the cue sheet that Claude writes at the end.
- **Strict tool use** (`strict: true` on a tool) is meant for applications that break on invalid tool inputs. It guarantees schema validation on tool names and inputs.

The crash came from a tool's input, so the fix is `strict: true` on the dimming tool. A response schema would not help here, because it does not apply to tool calls.